An airline-crew rostering helper was prototyped on the Claude API with `claude-sonnet-5`, and production will run on Amazon Bedrock. The developer wants to know how the model's name changes there before writing the deployment template.

For dateless Claude models, meaning the 4.6 generation and later, Bedrock's base model ID puts `anthropic.` in front:

```text
anthropic.claude-{name}-{major}[-{minor}]
```

Claude Sonnet 5 becomes `anthropic.claude-sonnet-5`. The same pattern gives `anthropic.claude-opus-4-7` for Claude Opus 4.7 and `anthropic.claude-opus-5` for Claude Opus 5, a major-version release with no minor segment.

Two details belong in the template's comments. Claude Opus 4.6 is an exception that still carries a suffix, as `anthropic.claude-opus-4-6-v1`. And on the `bedrock-runtime` endpoint the value to pass is an inference profile ID, which is the base model ID with a prefix such as `global.` or `us.` ahead of it.